While testing a game studio's dialogue-writing tool, a producer begins connecting her company's Claude organization to pay for usage, changes her mind at the spending screen, and backs out. The tool then shows a generic crash page. The developer needs to handle this path of Linked billing, which is in beta under Claude Platform OAuth. Each screen of the approval page has a **Cancel** button. Clicking it creates no connection, and the app receives `access_denied` when the browser comes back. The tool should treat the customer as not linked by this attempt and offer a way to start again. It should not announce "you canceled," because `access_denied` has other causes, such as the person lacking the Admin or Billing role in any organization eligible to link.